Eager input streaming is a per-tool option in the Claude API that removes the long silent pause that occurs on a streamed response while Claude generates a large tool argument. A developer enables it by adding one field to the definition of a user-defined tool:

```json
"eager_input_streaming": true
```

Input fragments for that tool then stream as they are generated. The option has a cost: the API no longer provides its validation guarantee for that tool's input. One exception applies on Claude Opus 5.6 and Claude Sonnet 5.6, where a tool that also sets `strict: true` is still checked.